**HTTP 400 and `Invalid workspace ID`**

While typing connection values from a chat message, an administrator at a university library tests Claude Desktop and gets HTTP 400 with the text `Invalid workspace ID`. The library is setting up Claude Desktop on 3P against Claude Models on Google Cloud (Anthropic managed), the Claude API operated by Anthropic and billed through Google Cloud.

An HTTP 400 like this one calls for checking three identifiers. The Claude workspace ID must match the one shown in the Claude Console, under **Settings > Workspaces**. The Google Cloud project ID must be right, and so must the model ID, such as `claude-sonnet-5-5`.

Opening the Claude Console from Google Cloud takes a role such as `roles/claude.admin`. An administrator without that kind of role asks someone who has it for the workspace ID.